**After every push: the starting setting for a repository**

**After every push** is the option that each repository starts with when it is added to Code Review, the Claude Code feature that reviews GitHub pull requests. Of the choices for when reviews run, this one runs the most reviews, and more frequent reviews increase spend. An Owner or Claude Ship admin can change when reviews run in Organization settings > Claude Ship on claude.ai to run fewer.